An admin has asked Felix why his Claude Code usage is so high, and his only answer is that he turns everything up to be safe. He would like a method he can defend.

The dial in question is the effort level, which signals how many resources the model should spend on a task. The recommended habit has three parts: start at the default, watch what comes back, and adjust one level at a time. `/effort auto` returns him to the model's default, and `/effort` followed by a level name moves him up or down.

Work that stops early and unfinished suggests the level is too low. Overthinking, slower responses or tasks he never assigned suggest it is too high. By repeating the loop, Felix learns which level each kind of task needs and can explain that choice to the admin or a coworker.